Kwame, a data analyst, has a Python loop on the Claude API in which Claude Sonnet 5.5 reasons about a sales question, calls a lookup tool, and gets the result back. To keep the history short, he filters Claude's reasoning out before resending its reply:

```python
kept = [b for b in response.content if b.type != "thinking"]
```

No error comes back, so he assumes the shortcut is harmless.

The Claude API does accept a replayed assistant turn with the thinking blocks (the content blocks that hold Claude's reasoning under extended thinking) left out. Acceptance doesn't mean that nothing was lost: Claude Sonnet 5.5 then continues the task without the reasoning it did before the tool call. The blocks should be kept, unchanged and with their signatures. Kwame can delete the filter and send the whole turn ahead of his tool results:

```python
{"role": "assistant", "content": response.content}
```